MCP tunnels are a research preview feature that requires an access request and is available only on the Claude API. In Claude Managed Agents (beta), a tunnel makes a private MCP server reachable, for example one fronting an internal ticket system or a company wiki. It can be paired with a cloud environment or with a self-hosted sandbox. The environment type makes no difference because Anthropic opens the MCP connection, even when you run a worker to execute tools on your own machines.